**Where does a tool's logic go in the Ruby MCP SDK?**

*Q: I wrote my Ruby MCP tool's logic as an ordinary instance method. Is that how the SDK expects it?*

A: No. In the Ruby SDK for the Model Context Protocol (the `mcp` gem), each tool is a class that subclasses `MCP::Tool`, describes itself through class-level declarations, and implements its logic in a class method named `call`. The outline, based on the weather tutorial's alerts tool:

```ruby
class GetAlerts < MCP::Tool
  tool_name "get_alerts"
  description "Get weather alerts for a US state."

  class << self
    def call(state:, server_context: nil)
      # tool logic goes here
    end
  end
end
```

The `class << self` block makes `call` a class method. Move your logic there, and give every additional tool its own subclass.